# Review notes: a draft tip sheet for Claude artifacts on an Enterprise plan

A colleague drafted five lines to prepare a team for Claude Docs, Claude Slides, and Claude Design. Each needs a correction.

**Draft: "We can't get these until October 15, 2026."**
That date is when the three turn on by default for Enterprise plans. An owner can switch them on earlier under Organization settings > Artifacts (claude.ai/admin-settings/artifacts). They are also available on Free, Pro, Max, Ultra, and Team.

**Draft: "Design systems come with every plan."**
Mark them as beta and list the plans: Pro, Max, Ultra, Team, and Enterprise. Free isn't among them.

**Draft: "In a doc, press Shift+F6 to get back to the text."**
F6 doesn't work with Shift in Claude Docs. F6 or Cmd+F6 (Ctrl+F6 on Windows) goes from selected text to the formatting toolbar, or to the "More actions" button of the table or code block holding the cursor. The way back to the text is Escape or Tab.

**Draft: "Tab always stops on every button."**
Add a caveat for Safari, where Tab can pass over buttons and links. The fix is Option+Tab.

**Draft: "Escape gets you out of any artifact and closes its panel."**
Two exceptions are missing. Legacy artifacts lack the Escape route out of their content; you can recognize them by controls at the top of the panel for viewing the code, copying the content, or downloading it. Also, an artifact opened from the Artifacts tab has its own page, so no panel exists to close.